# Troubleshooting: 400 error on a Managed Agents memory store request

**Symptom.** An application that uses Claude Managed Agents (beta) can create agents and sessions, but its memory store requests return HTTP 400.

**A cause to check first.** The request may carry two beta values. Most Managed Agents endpoints require `anthropic-beta: managed-agents-2026-04-01`, so a team with a hand-written HTTP client may attach it to every call and then add the memory value on top. Memory store endpoints use `agent-memory-2026-07-22` instead of the general value, and sending the pair together produces a 400.

**Fix.** Send one beta value on memory store requests:

```
anthropic-beta: agent-memory-2026-07-22
```

Keep `managed-agents-2026-04-01` for agents, environments, sessions, vaults, deployments and deployment runs. With an SDK, remove any manually added beta header, because the SDK picks the right value: the memory one for `client.beta.memory_stores.*`, and the general one for the six other resource groups.

**Methods to exercise afterward.** In Python and TypeScript, three levels live under the memory store namespace, and each has its own method set:

| Level | Methods under `client.beta` |
| --- | --- |
| Store | `memory_stores.create` / `retrieve` / `update` / `list` / `delete` / `archive` |
| Memory in a store | `memory_stores.memories.create` / `retrieve` / `update` / `list` / `delete` |
| Version of a memory | `memory_stores.memory_versions.list` / `retrieve` / `redact` |

A missing method at a lower level is not a header problem. Individual memories cannot be archived, and memory versions can be neither deleted nor archived; `redact` is their only method besides listing and retrieving. Go exposes the same levels as `MemoryStores`, `MemoryStores.Memories` and `MemoryStores.MemoryVersions`, the last with `List`, `Get` and `Redact`.